Two technicians at a materials lab use the same bench computer under one generic computer login. One of them signs in to Claude Desktop with his own Claude account and finds his colleague's conversations in the history, even though she logged out of the app the evening before.

The lab manages Claude Desktop through the Enterprise Admin Console, where conversation history stays on the device. The app keeps that history for each computer login and organization, not for each Claude account, and **Log out** doesn't delete it. Members of the same organization who share a computer login therefore see each other's conversations. The fix is at the computer level: the lab's administrator should give each technician their own computer login, so that each person's history is kept separately.